`file_id` values in a code execution tool result identify the files Claude saved to its output directory during a Claude Messages API request. Files written elsewhere in the container aren't returned. To collect the IDs, find content items of type `bash_code_execution_tool_result`, confirm that the inner content's type is `bash_code_execution_result`, and read each block in its `content` list. With the Python SDK, where `response` comes from `client.messages.create`:

```python
file_ids = []
for item in response.content:
    if item.type == "bash_code_execution_tool_result":
        if item.content.type == "bash_code_execution_result":
            for output_block in item.content.content:
                file_ids.append(output_block.file_id)
```